**Q: How do I point Anthropic at our own S3 bucket? A curl command would be ideal.**

Register the bucket as External Storage with the Claude API's beta Create External Storage endpoint:

```bash
curl https://api.anthropic.com/v1/organizations/external_storage \
    -H 'Content-Type: application/json' \
    -H 'anthropic-version: 2026-10-21' \
    -H 'anthropic-beta: efs-2026-10-01' \
    -H "Authorization: Bearer $ANTHROPIC_API_KEY" \
    -d '{
          "provider_config": {
            "account_id": "111122223333",
            "bucket_name": "acme-safety-retention",
            "region": "us-east-1",
            "type": "aws"
          },
          "user_profile_id": "uprof_01SDCCSbTxrXDpWc1phhtcfK"
        }'
```

The `anthropic-beta: efs-2026-10-01` header is required. `account_id` is the 12-digit ID of the AWS account that owns the bucket, and `bucket_name` goes in without `s3://`. `user_profile_id` is optional. If you set it, it can't be changed later, the storage attaches only to Workspaces with that profile, and the bucket's setup must name the same ID.